When a Claude Code update has installed in the middle of your work, you can switch to the new version and come back to the same session. The footer offers a restart once the install is done, and typing `/restart` (or its alias `/update`) relaunches Claude Code, applies the update, and resumes that session. This only works on a Pro, Max, or Ultra plan, with a native macOS or Linux install rather than WSL, and on v2.1.288 or a later version.